**Will a shared sticker name the studio that made the app?**

A small studio runs a white-label greeting card app for several retailers. Claude draws the card art, and the developer spots embedded metadata in the downloaded PNGs. She wonders whether it prints her studio's name or the customer's prompt.

It contains neither. On the Claude API, supported media files generated with Claude's code execution tool and downloaded through the Files API carry a C2PA Content Credential. This is a cryptographically signed manifest stored in the file's metadata. It names Anthropic as the issuer, includes a timestamp, and records this action description:

> "Claude provided this file at the request of a user and may have created or modified the file contents."

Nothing about the developer, the developer's organization or the request is written into the manifest. The wording says Claude "may have created or modified" the contents, so the app should not present it as proof of sole authorship.